**OpenTelemetry tracing in the Anthropic TypeScript Vertex SDK**

Native OpenTelemetry tracing was added to the Anthropic TypeScript Vertex SDK client in version 0.21.0 on 2026-10-14. If an app registers a global tracer provider, the upgraded SDK creates spans with it, and those spans are exported along with the app's other traces. Requests also receive trace context headers from the global propagator. Either of two settings disables it. The first is a client option:

```ts
openTelemetry: false
```

The second is an environment variable:

```sh
ANTHROPIC_OPEN_TELEMETRY=false
```